A release manager is frustrated that code changes sit open for a long time before they are merged, and that some merged changes break things that used to work. She looks for reported numbers on both problems. In Anthropic's case study on Bito, CEO Amar Goel said that "Bito's AI tooling boosts pull request cycles to be 89% faster — 1/10th the time from open to merge — with 34% fewer regressions." A pull request cycle here is the span from opening a proposed change to merging it, and a regression is a break in something that previously worked. Goel based these figures for Bito's Claude-powered tools on feedback from companies like PubMatic, Gainsight and Privado. The release manager cites them as Goel's claim drawn from that feedback.